# Troubleshooting: teachers cannot reach a connector in a Claude for Teachers district organization

**Applies to:** the free Claude Enterprise organization that a US K-12 school or district sets up under Claude for Teachers.

**Symptom.** Teachers have joined the organization and can sign in, but a connector they expected to use is unavailable. An example is the Learning Commons connector, which comes with the offering and supplies state standards, underlying learning components and progressions, and high-quality curricula.

**First check: has an administrator chosen the connector?** A new school or district organization starts with every connector off. Teachers reach only the connectors that an admin selects, and that choice is made in **Organization settings**. If nobody on staff can use any connector, this default is the first thing to look at. Open Organization settings and enable the connectors that teachers should have.

**Second check: what does the teacher's role allow?** When some teachers can use the connector and others cannot, compare their roles. Admins manage members and assign roles in Organization settings, and a role controls three things for each teacher: features, models, and connectors. The same check is worth making when a teacher reports a missing feature or a missing model, because roles cover those as well.

**Third check: who is asking?** Claude for Teachers serves educators only. Student accounts are outside the offering, so no connector or role choice is meant to give students access.

**If the problem remains.** An administrator with a question about setting up Claude for Teachers for a school or district should contact Claude Support.